**Fallback classes for statuses the SDKs don't name**

`AnthropicServiceException` (Java), `APIStatusException` (PHP) and `APIStatusError` (Ruby) catch every Claude API error response, which makes them the route to a status with no dedicated class, such as 402 (`billing_error`). After catching, compare `statusCode()` in Java or `status` in PHP and Ruby. The Rust SDK has a similar rule: when a status has no `ApiErrorKind` variant, compare `error.status()` on the value bound by `CallError::Api(error)`.

```ruby
begin
  # Claude API call
rescue Anthropic::Errors::APIStatusError => e
  if e.status == 402
    # billing or payment problem
  end
end
```